**"Find missing sessions" in Claude Desktop**

"Find missing sessions" brings back Code sessions that have disappeared from the session list. It applies to sessions on the computer that is currently in use, and it sits on the page that lists all of the user's Code sessions. Claude Desktop added it in v19.39161.1, which was released on 2026-12-17.